A university's continuing-education coordinator is asked three things by her dean: how many people signed up for the online symposium, how many showed up overall, and how many came to the afternoon workshop. Each question maps to a different report in the Zoom Events API, as inventoried by the partner-built Zoom plugin for Claude.

```
GET /zoom_events/events/{eventId}/reports/ticket_registration
GET /zoom_events/events/{eventId}/reports/event_attendance
GET /zoom_events/events/{eventId}/reports/sessions/{sessionId}/attendance
```

For sign-ups she uses the first path, the event registrations report (`EventRegistrationsReport`). For overall turnout she uses the second, the event attendance (Live or Lobby) report (`EventAttendanceReport`). The workshop question concerns a single session, so the third path applies: the session attendance report (`SessionAttendanceReport`), which takes the workshop's session ID along with the event ID.